**Q: I'm making a web app where someone drags in an image of a metal part and gets a STEP file back. Should I give Claude tools and let it improvise, or script the process?**

Script it. This app is a perfect candidate for a workflow, meaning a predetermined series of calls to Claude through the Claude API. Two things make it fit: you have a pretty good idea of exactly what to do once a user supplies an image, and you can easily write that out in code as predefined steps ending in the STEP file (an industry standard for 3D models). Letting Claude improvise with tools is the agent approach, which is for cases where you're unsure what task or parameters Claude will get.